"May the agent reach this domain?" and "may the secret be used for this domain?" are answered in different places in Claude Managed Agents, and a request with a vaulted environment-variable secret fails unless both answers are yes. Reachability belongs to the environment, which must be `unrestricted` or list the host in its own `allowed_hosts`. Permission to substitute the secret belongs to the credential, and it grants no network access by itself. That second setting is the credential's `networking.allowed_hosts`.